**How strict is the digest rule during an MCP tunnel upgrade? One image shows a digest I don't recognize, but it's probably fine.**

Stop there. When upgrading a Claude Enterprise MCP tunnel, a digest is acceptable only if you verified it or built it yourself for this release.

On Helm, that means reading `rendered.yaml`, the output of `helm template` for the new chart, and continuing only if every `image` entry carries such a digest. One unrecognized digest is enough to halt.

Docker Compose installs follow the same rule for `PROXY_IMAGE` and `TUNNEL_CLIENT_IMAGE` in `.env`. It carries extra weight there because the daily renewal also runs whatever image `PROXY_IMAGE` points to.